# How to keep Claude Code sessions from reaching a host through a self-hosted Agent Proxy

A self-hosted Agent Proxy is the HTTPS proxy that your runners and their sessions connect to. Cutting sessions off from a host takes two things together: the runners stay under the runner egress rule, which governs their outbound traffic, and the host is blocked at the proxy.

1. **Confirm the egress rule.** Check that every runner is still under the runner egress rule.

2. **Pick a blocking method.** One option is a request hook, which works in sessions with or without a bundle. Check how the hook matches hosts when you write it. The other option is to leave nothing that allows the host. Go through your Claude Tag bundles, which decide the hosts that sessions reach, and through any directly added connectors or domains. Look at wildcard entries as well as exact names, since a wildcard can allow the host too.

3. **Check for hosts that need no bundle.** Removing every allowance isn't always enough, because sessions reach certain hosts with no bundle at all. The Anthropic hosts allowed by default are one such group. Depending on your organization and the kind of session, they include `*.frame.claudeusercontent.com` (the Artifact host), `code.claude.com`, and HTTPS `GET` and `HEAD` requests to `claude.com/docs`, `claude.com/blog`, and `claude.com/resources/articles`. To close one of these, use a request hook, or add the host to a bundle as a blocked domain, which takes effect in the sessions that bundle applies to.

4. **Treat GitHub separately.** Blocking GitHub's hosts at the proxy has limits. If GitHub is the destination you want closed, review those limits before you count on the block.